The address api.markifact.com is the endpoint reached by a component called Markifact, which a Claude marketplace listing shows under "What's included" for a Facebook and Instagram advertising plugin. Two more items sit beside it in that list, getting-started and meta-ads. Together the three make up the listed contents of the Meta Ads by Markifact plugin.